Form Creator, a plugin for Claude that works with Jotform, covers the responses to a form in addition to the form itself. Its marketplace listing states that it can review responses, compare answers, and export selected submissions. The listing names two export formats for those submissions, CSV and Excel. Users connect their Jotform account to work with forms they can access.